During a capture of the standings, a fantasy-football helper's browser redirects to a new address. You return only the picture plus the updated page list, and the change goes unmentioned on that result.

The browser use tool (`browser_toolset_20260801`) renders tab changes as a Tab Context footer appended to text. When a result has no `text` block, the Claude API neither renders nor remembers its `browser_state` tab context. The footer waits for the next result that has both text and the block.

To deliver the change with the screenshot itself, put a short text block next to the image and the `browser_state` block:

```json
{ "type": "text", "text": "Screenshot captured." }
```

One exception applies. If the block's `state_changes` reports a download event, the API creates a text block for the download lines, and the footer follows them just as on any result with text.